Fallback credit's beta status has a practical consequence: requests that use it need a beta header. On Claude Platform, beta headers are the means of reaching experimental features and new model capabilities before they become part of the standard API. For fallback credit, which lowers the cost of retrying a refused Messages API request on another model, send `fallback-credit-2026-07-01` on the first request and on the retry, and put the refusal's `fallback_credit_token` on the retry.